Naming a review helper after the advisor feature can backfire in Claude Managed Agents (beta). If a coordinator has `advisor` set to `{"type": "enabled", ...}` in its `multiagent` block and also lists an agent under one particular name, the request is rejected with a 400. The conflicting name is `anthropic.advisor`, which an enabled advisor (the model the primary thread consults for guidance) reserves.